A team lead at a design agency wants her staff to read each online query before it leaves the device. In the Claude tab of Claude Desktop on third-party (3P), though, lookups through the built-in `websearch` server simply run.

That is the default: each built-in web search in the Claude tab runs without an approval prompt, and the entry needs no `toolPolicy` for that. To have Claude Desktop ask before every search, in Auto mode too, the administrator sets `web_search` to `"ask"` in the entry's `toolPolicy`:

```json
{
  "managedMcpServers": [
    {
      "name": "Web search",
      "server": "websearch",
      "provider": "tavily",
      "headersHelper": "/opt/org/bin/tavily-headers",
      "toolPolicy": { "web_search": "ask" }
    }
  ]
}
```

Setting `WebSearch` to `"ask"` in `builtinToolPolicy` has the same effect. Versions before Claude Desktop 19.9903.0 prompted for each search unless `web_search` was `"allow"`.